**Field-by-Field Porting Table: A Claude Haiku 4.5 Request on Claude Haiku 5.5**

Claude Haiku 4.5, the previous-generation Haiku, is still served, so one codebase may build requests for both it and Claude Haiku 5.5. The table shows what each part of an older request meets on the newer model.

| Part of the request | Claude Haiku 4.5 | Claude Haiku 5.5 |
|---|---|---|
| Context window | 200K | 1M |
| Max output | 64K | 128K |
| Style of thinking | Manual extended thinking | Adaptive only, on by default |
| `budget_tokens` | Used for manual thinking | Returns a 400 |
| `effort` | No such parameter | `low` through `max`, default `medium` |

Thinking is the model's reasoning before it answers. Because the two models expose opposite controls, a shared request builder has to branch: `budget_tokens` goes only to Claude Haiku 4.5, and `effort` goes only to Claude Haiku 5.5.

Two habits from Claude Haiku 4.5 code must be dropped, since Claude Haiku 5.5 answers each with a 400. One is assistant prefill, where the request supplies the opening of the assistant's reply. The other is a sampling parameter with a non-default value. API version `2026-10-21` is stricter still and rejects any value, so resetting the parameter to its default doesn't help there and the field has to be removed.

Two thinking settings are worth adding deliberately on Claude Haiku 5.5. `thinking: {type: "disabled"}` switches thinking off, provided effort is `high` or below. `display: "summarized"` returns summaries of the thinking, whose text is otherwise omitted.